**Is there a way to see every batch I've submitted, or do I have to keep track of the IDs myself?**

The Claude API can list them for you. Send a `GET` request to `/v1/messages/batches`, the List Message Batches endpoint, which is part of the Message Batches API. It lists all Message Batches within a Workspace, and the most recently created batches come back first, so a batch you just submitted appears near the top.

```bash
curl https://api.anthropic.com/v1/messages/batches \
    -H 'anthropic-version: 2026-10-21' \
    -H "Authorization: Bearer $ANTHROPIC_API_KEY"
```

The results are paginated. One response holds 20 batches by default, and the `limit`, `after_id` and `before_id` query parameters control the page size and position.